"Margin concessions are shown, never absorbed" is a rule of the `quote-build` skill in Anthropic's Claude for Manufacturing plugin. If a quote revision is a price drop with no change in scope, then margin moved, and the revision's change record says so explicitly with the before and after. It does not present the lower price as though a cost had changed. The skill explains that an estimator needs to see how much room is left before the next round, and a manager needs to know what the job is actually worth.